A real-estate due-diligence service routes each property file to a different Claude model, and its developer has started an 18-row spreadsheet to track how much text each one can read and write.

Two rows would cover today's lineup. Every current Claude model except Claude Haiku 4.5 has a 1M-token context window (how much a request can hold) and a 128K-token max output (the longest response). That takes in all current Fable, Mythos, Opus and Sonnet models, plus Claude Haiku 5.5; the Mythos models are limited to verified organizations. Claude Haiku 4.5 is the exception, at 200K context and 64K output.

A spreadsheet can go stale, so the router can read live limits from the Models API instead. In Python:

```python
for m in client.models.list():   # auto-paginates; do not use .data
    print(m.id, m.max_input_tokens, m.max_tokens)
```

Here `max_input_tokens` is the context window and `max_tokens` is the max output.